Consider a support assistant on the Claude API whose fallback is an older model that cannot read the primary model's thinking. It cannot have both the older model and the newer reasoning on the same turn. Where the reasoning matters more, each conversation finishes on the model that did the thinking, and a different model is picked only when a new conversation starts. Where the older model matters more, those turns go without it. This choice is the routing trade-off of preserved thinking.